# Acceptance tests for a storage webhook handler

These tests describe correct behavior for a service that receives `external_storage.failed` and `external_storage.recovered`. Both are organization webhook events (beta, Claude API) about customer-owned storage buckets that Anthropic checks daily.

**Test 1: the same first moves.** Given either event, the handler returns `2xx` and then gets the bucket whose ID is in `data.id`. It branches on `status.healthy` from the response.

**Test 2: request shape.** The lookup authenticates with an Admin API key or an `org:admin` token and carries the storage beta header:

```http
GET /v1/organizations/external_storage/estrg_01SDCCSbTxrXDpWc1phhtcfK
anthropic-beta: efs-2026-10-01
```

**Test 3: honest labeling.** The alert presents `status.healthy` as the result of the latest check that reached a result, with `status.last_checked_at` as its time. It never calls the value a live test.

**Test 4: first unhealthy reading.** Given `status.healthy` of `false` for a new failure, the handler opens three tasks:

1. Tell the Anthropic account team at once, since Sealed Safety Data that doesn't reach the bucket might be lost.
2. Work on fixing the bucket.
3. Get the bucket again about a day after `status.last_checked_at`.

**Test 5: still unhealthy.** Given `false` at the recheck, the handler reopens tasks 2 and 3 only. The account team hears once for each failure.

**Test 6: affected workspaces.** The event doesn't name workspaces. The handler lists them with `include_default=true`, sending `anthropic-beta: efs-2026-10-01` on this request as well. It reports each workspace that has the bucket's ID in an `external_storage_id` field under `inference_data_privacy`.